**Didn't Chrome side panel chats always carry over to the Claude apps?**

No. Before the change that Anthropic announced on August 12, 2026, a session in the side panel of the Claude in Chrome extension was separate from sessions in the Claude apps. Context and conversations did not carry between the two, so what you discussed with Claude in the browser stayed apart from your work in the apps. The August change ended that separation by making the side panel run the same Claude Cowork session that is used on desktop, web, and mobile for longer, multi-step work.